Strong fundamentals and breach-ready architecture will determine which organizations are best placed as AI speeds up attacks, Anthropic predicts. The first means that AI-assisted scanning turns up fewer bugs to begin with. The second means agent deployments that were "architected for breach from day one." Having the most advanced AI will not necessarily put an organization in that group, according to Anthropic's "Zero Trust for AI agents" guide.